**What should I audit when Anthropic turns down an EFS bucket at workspace save that had already tested fine?**

With customer-owned Amazon S3 storage for Enterprise Frontier Safeguards (EFS, in beta), Anthropic repeats the **Test setup** checks the first time you select the bucket for a workspace and save. Look for a change since the pass in four places: a bucket setting, the bucket's KMS key, an IAM role, or an AWS organization policy. The other possible reason is that another Anthropic organization has used part of this setup or, if your roles have fixed names, this AWS account.

Fix the cause and save again, or contact your Anthropic account team if you can't identify it. That advice doesn't cover a lone failed check starting "Another organization's External Storage", which has its own remedy.